Notes or a prompt are the two starting points for producing a laid-out presentation, document, social post or website through one plugin in the Claude marketplace. Smart layouts arrange the material, themes can be customized, and AI visuals are part of the result. These are the claims made in the marketplace listing for Gamma on claude.com.